Some rows in Samuel's report have blank labels. He builds operations summaries for a hotel group, drawing on Terraform's view of the company's Anthropic notification endpoints, and he suspects the lookup has failed for those rows.

The blanks are expected. In the Anthropic Terraform provider's `anthropic_beta_organization_webhooks` data source, each item has two human-readable String attributes. `name` is a short label for the webhook endpoint, and `description` holds notes about it. Each is an empty string when none was given, so an endpoint created without a label or notes shows `""` in that attribute.

Samuel's report logic should therefore test for an empty string. For an unlabelled row he can show the item's `id`, the ID of the webhook endpoint, instead. Both attributes are read-only here, and the provider is in public beta.